Marcus builds tools for a grant-writing nonprofit. He ends each agent conversation with "now review your own draft," and the review tends to repeat the draft's own reasons for skipping a section. He wants a checker that never heard those reasons.

Outcomes in Claude Managed Agents (beta) supplies one. When Marcus sends a `user.define_outcome` event to start an outcome with his rubric, which spells out what "done" looks like and how to verify it, the platform provisions a grader: a second agent whose only job is to check. The grader is independent. It runs in its own context window and can't see the writer's reasoning, so the writer agent can't talk it into anything. After each writer turn it reads the artifact against the rubric, then passes it or returns a per-criterion list of gaps. The rubric still has to make the grader produce evidence, or it approves whatever it is shown.